**Our winning Claude API configuration dropped below the quality bar in the last confirmation run. Do we ship it anyway or start over?**

Neither. In a measured latency-optimization search on an eval, a chosen result that fails the quality bar in the final re-run is replaced. Take the next configuration in its tied set, or the next eligible configuration, and re-run that one. The same applies if the result breaks the limit on the second wait, a wait you constrain alongside the one you chose to optimize. Eligible means that the configuration, with the changes it carries, clears the quality bar, holds any limit on the second wait and sits within the cost limit per task.